Whenever a message arrives at `/hooks/agent`, a farm co-op's ordering portal decodes the JSON and acts on it. A reviewer points out that the script never checks who sent the request.

Claude Managed Agents (beta) webhooks are signed, and the PHP SDK checks the signature in one call. `$client->beta->webhooks->unwrap()` takes two inputs: the raw request body, read from `php://input`, and the request headers. It validates the signature against `ANTHROPIC_WEBHOOK_SIGNING_KEY`. The result is either the typed event or a thrown `Anthropic\Core\Exceptions\WebhookException`:

```php
use Anthropic\Core\Exceptions\WebhookException;

try {
    $event = $client->beta->webhooks->unwrap(
        file_get_contents('php://input'),
        getallheaders(),
    );
} catch (WebhookException $e) {
    http_response_code(400);
    exit;
}
```

The portal replaces its own decoding with `$event` and runs its order logic only after the call returns. Rejecting the request in the `catch` block is the application's choice of response.